**Do I keep `claude-haiku-4-5@20251001` as the model ID after switching to Claude Models on Google Cloud (Anthropic managed)?**

No, change it to `claude-haiku-4-5-20251001`. When you migrate from Claude Models on Google Cloud (Google managed) to Claude Models on Google Cloud (Anthropic managed), the ID of any model earlier than Claude 4.6 needs one edit: the `@` in front of the snapshot date becomes a hyphen.

```text
Google managed:    claude-haiku-4-5@20251001
Anthropic managed: claude-haiku-4-5-20251001
```

Searching your code and configuration for Claude model IDs that contain `@` will show which ones to update.